**Months ago someone on my team gave one `bedrock-mantle` project its own retention mode. Does that matter now that we're rolling out ZDR?**

It does. On Amazon Bedrock's `bedrock-mantle` endpoint, a mode set on a project overrides the account's mode. If you set the account to `none` for zero data retention (ZDR), that project keeps following its own setting until you change it. Go through your projects and update each one that has a mode of its own. There are exceptions: don't change the mode where the account or project serves Claude Fable, since `none` can block it, or where a checked model's `allowed_modes` lacks `none`. If the project was set up for Enterprise Frontier Safeguards, ask your Anthropic account team before changing it.